The telehealth/support app is the second scenario listed in the Zoom Plugin's reference for the Zoom Video SDK on React Native. In this scenario, users join secured sessions from mobile clients. The reference also tells developers to apply strict handling of camera and microphone permissions and of consent. The Zoom Plugin itself is a partner-built Claude plugin found in the anthropics/knowledge-work-plugins repository on GitHub.